**Q: If MCP values openness so much, why have private channels at all, and why split conversations over several tools?**

SEP-994, the Model Context Protocol (MCP) communication proposal created on 2025-07-17, describes its framework as a balance between openness and practicality, and gives a reason for each piece.

Being public by default maximizes transparency and community participation. Going private when necessary protects security and personal matters. Separating channels (Discord, GitHub Discussions and GitHub Issues) keeps discussions organized and searchable. The documentation requirements ensure that MCP decisions are preserved and can be discovered later. Private spaces are thus a limited exception, and the split between tools exists for the sake of organization and search.